`VIDEO_SINGLE_INDIVIDUAL_STREAM` is the `data_opt` value for opening a Zoom RTMS video media socket that follows one participant camera stream at a time. Per the Zoom Plugin's RTMS reference, the app then subscribes to `PARTICIPANT_VIDEO_ON` and `PARTICIPANT_VIDEO_OFF`, chooses a `user_id` when an event arrives, sends `VIDEO_SUBSCRIPTION_REQ` on the signaling socket and waits for `VIDEO_SUBSCRIPTION_RESP`. The newest successful subscription replaces the previous participant stream.